**The `WorktreeCreate` hook**

A `WorktreeCreate` hook in Claude Code takes over the creation of worktrees, the separate working directories that keep parallel sessions from editing the same files. Once configured, it replaces the default `git worktree` logic entirely. That includes the location: worktrees can go somewhere other than `.claude/worktrees/`, which is where Claude Code puts them by default. The hook prints the directory it created so that Claude Code can use that path as the session's working directory. Because the default git behavior is gone, `.worktreeinclude` is not processed for `--worktree`, so copy local configuration files inside the hook script.